**A small script to try compaction end to end**

*Before wiring this into our backend I want something short in Python that I can run and check. What's the smallest realistic test?*

Build a brief history, request a summary, and print the stop reason. On-demand compaction is a beta feature of the Claude API, so the Python SDK call goes through `client.beta.messages.create` with the `compact-2026-09-04` beta, and messages are typed as `BetaMessageParam`:

```python
import anthropic
from anthropic.types.beta import BetaMessageParam

client = anthropic.Anthropic()

history: list[BetaMessageParam] = [
    {"role": "user", "content": "Help me plan a vegetable garden."},
    {"role": "assistant", "content": "Start with tomatoes, beans, and lettuce."},
    {"role": "user", "content": "Which should I plant first?"},
]

response = client.beta.messages.create(
    model="claude-opus-5-6",
    max_tokens=16000,
    betas=["compact-2026-09-04"],
    messages=history,
    compaction={"type": "summarize"},
)
print(f"Stop reason: {response.stop_reason}")
```

A completed summary reports `compaction` as the stop reason. Expect one `compaction` block and no answer to the planting question.